**Can I see risk detection cost without digging through provider bills?**

*My manager wants a number for what one check costs in our self-hosted Claude Managed Agents deployment. I figured the only route was to comb through our inference provider's invoice for Claude Haiku 5.5 calls.*

There is a more direct route. The **Risk detection** page shows administrators the cost of the last completed check, a check being one run in which risk detection reviews sessions. If you aren't an administrator, ask one to read the figure for you.

Note which check the number describes before you report it. The first check reviews sessions from the last 28 days, whereas each daily check after it reviews new and changed sessions since the previous one. The charges themselves still come from your inference provider.